**Troubleshooting: Claude sent or changed an email in Gmail without asking**

*Symptom:* With the Gmail connector on in Claude, a message was sent, moved to Trash, or marked as spam, and no approval request appeared.

*Cause 1: the conversation was in Auto.* **Permission mode** is a message box setting that controls when Claude asks before acting, and new conversations can start in **Auto**. In that mode, Claude can use a tool marked **Needs approval** without asking unless an automated check flags the action as risky, and the check can miss risky actions. If your message box has the setting, select **Manual**, which can also be labeled **Manually approve**. In Claude for iOS and Android, select **+** to find it.

*Cause 2: Skip all approvals was selected in Cowork.* That choice removes the automated risk check as well.

*Cause 3: the tool is set to Always allow.* Open claude.ai/customize/connectors/yours, select **Gmail**, and find **Tool permissions**. Tools that make changes begin at **Needs approval**. Once a tool is switched to **Always allow**, Claude can use it without asking until you select **Needs approval** again. To turn the tool off, select **Blocked**.

*Cause 4: a scheduled task made the change.* Every scheduled task carries its own approval mode. If you chose **Allow for all scheduled runs** when Claude asked, later runs can use that tool with no prompt. To reverse this, open the task, set it to **Manual**, and remove any approval listed under **Always allowed**.